# Worked example: interpreting `bashEditDiff` in a Claude Code PostToolUse hook

`bashEditDiff` is Claude Code's record of what a Bash command changed under a Git repository while it ran. It reaches a `PostToolUse` hook inside `tool_response`, requires v2.1.269 or later, and is a best-effort public beta whose shape may change. Git-ignored files and submodule files are left out, and background or read-only commands have no diff.

Suppose that recording is active and a code generator touches seven files. An abbreviated record looks like this:

```json
{
  "changedFiles": ["/path/to/src/app.ts", "/path/to/src/new.ts", ...],
  "createdFiles": ["/path/to/src/new.ts"],
  "files": [
    {"filePath": "/path/to/src/app.ts", "hunks": [...]},
    ...
  ],
  "moreFiles": 2,
  "shared": true
}
```

- `changedFiles` names all seven by absolute path. Its cap is 200 entries, and it appears whenever `files` has a diff or `moreFiles` exceeds zero.
- `files` stops at 5 display diffs. An entry for an added file has `created` set to `true`, and one for a removed file has `deleted` set to `true`.
- `moreFiles` is `2` because two changed files have no diff in `files`.
- `createdFiles` picks out the paths in `changedFiles` that Claude Code can tell were created. Its counterpart `deletedFiles` is missing here, since each of these arrays is absent when empty. Both need v2.1.335 or later.
- `shared` warns that another Bash tool call, such as a subagent's, ran in this repository at the same time, so some listed changes may belong to that command.

Two more booleans could have appeared. `unavailable` marks a diff that is incomplete or could not be taken. `skipped` marks a Git command that moves the working tree, such as `git checkout` or `git stash`, for which Claude Code takes no diff.